Lena keeps a personal API key on her laptop for weekend projects, and she is also logged in to claude.ai. Her employer has just switched Claude Code to work-account logins for its LLM gateway, and she wants to know which of her credentials the gateway will receive.

The employer's setup uses `inferenceIdpOidc`, a managed setting in Claude Code v2.1.347 or later that has developers sign in to an LLM gateway with company accounts. In a session that uses this company sign-in, Claude Code sends the gateway one thing for authentication: the token from that sign-in.

Four other credentials are not sent to the gateway in such a session. They are the developer's own API key, an auth token, the output of `apiKeyHelper`, and a claude.ai login. Lena's personal key and her claude.ai login therefore do not go to the gateway.